An Anthropic program gives approved organizations more access, and it can reach an end customer's traffic on a platform built on Claude. Approval belongs to the end customer's own Anthropic organization. Requests pick up the approved program when they carry the ID of a user profile, the record identifying that customer, and the profile is connected to the organization. That connecting step is called linking and happens in the Verification Portal. It grants no approval alone, and Cyber Verification Program access levels still need to be switched on per profile.